All 21 ICD-10-CM chapters, with their code ranges, can be listed for orientation in the ICD-10 MCP connector by calling `icd10_chapters`. Browsing by chapter, body system or condition type, such as "diabetes" or "circulatory", is done with `icd10_category`. Moving to a more specific or a broader code along the parent-child relationships of the code tree is the role of `icd10_hierarchy`. These three tools appear in the tool reference of Anthropic's Prior Authorization Review Skill.